Prosper Global supports the DHIS2 health information system for Pakistan's national TB program, across 7 provinces and more than 15,000 facilities. The humanitarian organization reported that Claude helped its team diagnose a complex failure in that system in a single conversation. Nayid Orozco, its AI Solutions and Delivery Manager, said such a diagnosis would normally take a senior developer several days, if not weeks.